`allowedChannelPlugins` set to an empty array in Claude Code managed settings blocks every channel plugin, meaning every plugin that could push messages into sessions. An empty array differs from an unset key, which falls back to the default Anthropic allowlist. One exception remains: a user can still load a channel plugin with the `--dangerously-load-development-channels` flag.

```json
{
  "allowedChannelPlugins": []
}
```